With dozens of add-ons arriving each month, Sunita, a tooling reviewer at a Claude Enterprise airline, opens every archive to sort simple text bundles from ones that bring in servers or command-line tools. She would like a quick first sort.

The `reach` field on the Plugin object in the Claude Plugins API classifies how far the served version, the one claude.ai serves to members, reaches. `remote` means it declares an MCP server or a CLI, or something that counts as one. `privileged` covers versions that are not `remote` but declare things such as hooks or settings. `contained` applies when neither fits, and `null` means not classified. The value is normally worked out when a version is stored, under the rules of that time, so older versions can differ. The Plugins API is for Claude Enterprise organizations only, not Claude Console organizations or those with HIPAA readiness enabled.